**Stopping users from adding a repository by its bare `https://` address**

Some addresses that users add as Claude Code plugin marketplaces, such as a plain `gitlab.com` or `github.com` repository link, are cloned and not fetched. Starting with v2.1.232, an administrator can refuse these by naming the address in the blocklist. Appending `.git` or a `#` followed by a ref does not let the link through, because both are ignored in the match. The entry type that does this is `url`, as in `{ "source": "url", "url": "https://gitlab.com/untrusted-org/plugins" }`, inside the managed setting `blockedMarketplaces`.